A university IT developer is asked to confirm that no Slack channel lets Claude contact a retired vendor's server. His script searches the rules for the exact host name and finds only the block.

That search is incomplete. With the Claude Tag API (beta, Claude Enterprise organizations only), Bundles hold allow and block entries plus credentials, and in an Anthropic-hosted environment a channel-level match overrides a workspace block. A full audit covers four places:

- **Allow entries in every Bundle.** Wildcards count: `*` matches all hosts, and `*.example.com` matches every host beneath `example.com`. `GET /domains` on a Bundle lists its entries.
- **Credentials in every Bundle**, since a matching credential lets a request through.
- **Each channel's own Bundle.** The API can't read it, so he inspects it in claude.ai.
- **Each channel's environment**, which governs certain requests outside the reach of domain entries.